The `self-hosted-sandboxes/` quickstart for Claude Managed Agents includes five variants that start the sandbox from the `session.status_run_started` webhook instead of a poller. They run on Cloudflare Containers, a Cloudflare Worker with no container, Daytona, Modal, and Vercel Sandbox. All five share one agent and one environment, which are created by running this command from `webhook-demo/`:

```
ant apply .
```